Per-user decisions can't be based on this self-hosted Claude Managed Agents object, because no user is identified in it. It names the agent by ID, next to a tenant ID and a workspace ID, and in the grant setup that Anthropic describes those two always read `default`. When a `wag` vault credential sets a scope or an authorization server tenant (`aud_tenant`), those values travel along as well. The object is the workload authorization grant.